About a minute passes before a hung MCP call fails on a self-hosted worker built with the TypeScript SDK for the Claude Managed Agents beta, provided you did not set a timeout on the MCP client. After that wait, the call to the MCP server that the worker wraps ends as an error tool result. The fallback responsible for this timing comes from the MCP SDK: its default request timeout.